**The memory retrieve call and its `content` field**

The retrieve call for Claude Managed Agents memory stores (beta) is `GET /v1/memory_stores/{memory_store_id}/memories/{memory_id}`. It returns one memory with its full content, always at the latest version. Older states come from the memory version endpoints, which expose the retained history of immutable snapshots. In the Python SDK, with `mem` as the memory and `store` as its store, the text is on `.content`:

```python
text = client.beta.memory_stores.memories.retrieve(
    mem.id,
    memory_store_id=store.id,
).content
```